**After the Ruby v2 upgrade, should I compare a Managed Agents event's type with a constant, a string or something else? I want to pick out the agent's messages.**

Use a symbol. In Anthropic's Ruby SDK v2 (Claude API version `2026-10-21`), the single-member enum for that event is removed, and its symbol takes the constant's place:

```ruby
# Before
event.type == Anthropic::Beta::Sessions::BetaManagedAgentsAgentMessageEvent::Type::AGENT_MESSAGE

# After
event.type == :"agent.message"
```

Required fields with one possible value, nearly all of them the `type` of a Managed Agents class under `Anthropic::Beta`, are now declared as a constant, matching what `Anthropic::TextBlockParam` already did. Optional fields are the exception. The `type` of `Anthropic::Beta::BetaManagedAgentsGlobToolConfigParams`, for example, still has its enum.